A Docker Compose install of a Claude Enterprise MCP tunnel had the wrong `TUNNEL_DOMAIN` in its `.env`. Its hosts never used another tunnel's ID or tokens, setup ran for no other tunnel, and no other tunnel lists its certificate authority (CA). This team revokes its setup tokens for the correct tunnel, then passes over the fingerprint comparison and the revocations on another tunnel's page. Had even one of those three things happened, that other tunnel would be the **wrong tunnel**, and cleanup steps 2 and 3 would be required.